# Why a real version ID can still be refused

Choosing a plugin's served version (the version members receive) in the Claude Enterprise Plugins API takes one Python call, with an older ID to roll back or a newer, stored but unserved ID to promote:

```python
client = anthropic.Anthropic()

plugin = client.organization.plugins.update(
    "plugin_01Hq3vX8kZcN2mB7pR4tY9wL",
    served_version_id="pluginver_01Jd5sK2nQ8wE4rT6yU1iO3p",
)
```

A correct ID is necessary, but four other conditions can block the request.

The first is ownership. Only organization-owned plugins can be re-pointed, and a member-owned one answers `403`.

The second is content scanning. Where it is on, the chosen version must be one that members can be served; otherwise the reply is `409 scan_pending` or `400 scan_failed`. A scan result that is unavailable can surface as a `503`, which is usually temporary. Choose a different version or contact support if it persists.

The third is timing. While an upload to the plugin or another served-version change is in progress, the reply is a `409` that has no `error_code`, and a retry shortly afterward is the remedy.

The fourth is naming. Suppose an older version of a library-marketplace plugin contains a skill called `account-research`, and an organization skill has since taken that name. Rolling back to it returns `409 skill_name_taken`. You can select another version, upload one with the skill renamed, or remove the organization skill in claude.ai.

Success has consequences of its own. The plugin is pinned, with no way to unpin it through the API or in claude.ai. Any wait is cancelled too: if a newer version was waiting for its content scan when you rolled back, it remains stored and reaches members only when someone chooses it.